**Questions and answers: `/help` and slash command testing in Claude Code**

These answers follow the testing guide (`testing-strategies.md`) of the command-development skill, part of the plugin-dev plugin in the GitHub repository anthropics/claude-plugins-official.

**Where does `/help` figure in pre-release testing?**
The pre-release checklist has six categories: Structure, Functionality, Edge Cases, Integration, Quality and Distribution. Appearing in `/help` is the first Functionality item. The remaining ones are a clear description, execution without errors, and working arguments, file references and bash execution (if bash is used).

**What does Structure check?**
A slash command is a Markdown file, so this category concerns the file itself. It must be in the correct location, carry the .md extension, have valid YAML frontmatter if it has any, and use correct Markdown syntax.

**What should an author do when the command is absent from `/help`?**
Four steps are recommended, in this order: check the location, check the permissions, check the syntax, and restart Claude Code.

```bash
# Check file location
ls -la .claude/commands/my-command.md

# Check permissions
chmod 644 .claude/commands/my-command.md

# Check syntax
head -n 20 .claude/commands/my-command.md

# Restart Claude Code
claude --debug
```

**Is being listed enough?**
A separate usability checklist also asks that the description be clear in `/help` and that the command's name be intuitive. Its other six items are well-documented arguments, helpful error messages, readable output formatting, progress shown by long-running commands, actionable results and good UX (user experience) for edge cases.